**The peek panel**

The peek panel opens when you press `Space` on a selected row in agent view, Claude Code's research-preview screen for background sessions (`claude agents`). It begins with the sentence the row truncates at the terminal edge: the exact question for a session waiting on you, the result for a finished session, or the full status sentence for a working one. Linked pull requests are listed next. Press `↑` or `↓` to peek at adjacent sessions without closing it, or `→` to attach. Most of the time it saves opening the full transcript.